If every result of a Claude API Message Batch drops into the `else` branch of a Ruby `case` statement, look at how the `when` values are written. A clause such as `when "succeeded"` tests against a String and never matches. The same mistake with `"ended"` keeps a check on the batch's `processing_status` from ever passing. Both values come back from the Claude Ruby SDK as Symbols, so the clauses need `:succeeded` and `:errored`, and the status check needs `:ended`.

```ruby
case entry.result.type
when :succeeded then puts "ok"
when :errored then puts "failed"
end
```